Who should deal with flagged messages when a screenwriting assistant, a storyboard tool and a casting helper all belong to one studio? The studio's developer first plans one reviewer per product, each limited to that product's workspace.

On Claude Models on Google Cloud (Anthropic managed), this work goes through the Safety Cases API, and five compliance permissions authorize it:

- `complianceReviewCases.get`
- `complianceReviewCases.list`
- `complianceReviewCases.update`
- `complianceReviewNotices.list`
- `complianceReviewItems.get`

The plan doesn't match their scope, because these permissions authorize the API for every workspace in the organization. They also come in just one predefined Google Cloud IAM role, `roles/claude.admin`; `roles/claude.user` and `roles/claude.viewer` include none of them. The developer picks one reviewer for all three products and grants that person `roles/claude.admin` on the Google Cloud project.